**What is the RUNBOOK.md file in the Zoom plugin's rivet-sdk skill for? Does the skill need it to work?**

The file `skills/rivet-sdk/RUNBOOK.md` holds the Rivet SDK 5-Minute Preflight Runbook, part of the partner-built Zoom plugin in Anthropic's `anthropics/knowledge-work-plugins` repository. It is a checklist to run before deep debugging of an integration built on Zoom's Rivet SDK, covering things like credentials, lifecycle order, event handling and quick probes.

The skill does not require it. The runbook describes itself as "an operational convention (recommended), not a required skill file." The entrypoint of the skill is `SKILL.md`.